**`scripts/check-endpoints.sh` in the secure-api-review example**

`scripts/check-endpoints.sh` is the policy script in Claude Academy's secure-api-review example for Claude Code. It fails when a field tagged pii in the OpenAPI schema reaches a log call or a raised error, which is rule 4 of the skill. Three places run it: the skill's instructions, the hook that fires after endpoint edits, and the pull request check.

```text
skill:        Run scripts/check-endpoints.sh and include its output in your summary.
hook:         "$CLAUDE_PROJECT_DIR"/scripts/check-endpoints.sh "${file#"$PWD"/}"
pull request: scripts/check-endpoints.sh claims-api/routes/*.py
```